**Does turning the setting down make Claude less capable?**

Priya, a product marketer, leaves Claude turned up to its most thorough level for everything. She assumes that anything lower would give her a weaker model, and she accepts slow replies as the price.

Her assumption about the effort setting in Claude Chat and Cowork is mistaken. Effort controls how thoroughly Claude works on a task before answering. Lowering it on a frontier Claude model leaves the core capabilities untouched: judgment, reasoning ability and pattern recognition all remain. What goes away is time spent on activities such as planning, exploring options in more depth, re-reading and verifying the work.

For a short tagline rewrite, where extended planning adds little, Priya can lower effort and get a quicker reply from the same model. If instructions start getting missed, she should raise effort and ask again.